Seconds after launching a memory reorganization for her tutoring app, Amara notices she picked the wrong batch of past sessions. She wants the job stopped before it runs any further.

In the Claude API's beta Dreams feature, that job is a dream, an asynchronous job that uses past sessions to produce a reorganized version of a memory store. Amara stops it by sending its ID to the cancel endpoint:

```
POST /v1/dreams/{dream_id}/cancel
```

This endpoint stops a dream whose status is `pending` or `running`, so it covers a job that hasn't started yet as well as one in progress. After she cancels, the dream's token usage counts can still keep changing, so the numbers she sees right after the call may not be the last ones.